# Advice column: a hardened machine and self-hosted Claude Managed Agents

*Our test machine blocks most outbound traffic and defaults to umask `077`. I want to try self-hosted Claude Managed Agents with Docker Compose on it. What will these settings break, and what don't they cover?*

Both settings affect the first start.

Begin with the umask. `077` is stricter than `022`, so extracting the release archive under it takes execute permission away from other users, and the server container is then unable to start the binaries. Change the umask first, or change it and extract a second time if you already unpacked:

```bash
umask 022
tar -xzf <archive>.tar.gz && cd <archive>/compose
```

The outbound rules come next. After creating `.env`, you build and launch from that `compose` directory:

```bash
docker compose up --build -d
```

That first build fetches from Docker Hub, the Alpine package repositories and GitHub releases, so those sources must be reachable.

Two matters remain that your hardening doesn't settle. One is inbound access. The server speaks plain HTTP on port 8400, and the default publishes that port only on the host's loopback address, `127.0.0.1`. Some Docker Engine releases older than 28.3.3 nevertheless let neighbors on the local network connect, so check your version and install the latest one.

The other is the machine's contents. Alongside the server and its PostgreSQL database, the stack runs workers that put each session in a sandbox container of its own. Because agent tools run in containers on this very host, it should hold nothing that you need to protect. The Compose stack is for development, not production.